Which label does a defective eval case get when a model audits a Claude evaluation suite case by case? A grader that turns away clearly right answers earns `grader_too_strict`, and one that passes clearly wrong answers earns `grader_too_lenient`. A shortcut that pleases the grader without solving the task is `trivially_cheatable`. A wrong, incomplete or arguable reference is `gold_suspect`, reasonable disagreement between two careful experts is `ambiguous`, and a question that a well-read model could answer without the intended work is `answerable_from_memory`. Any remaining source of misleading results goes under `other`. The per-case auditor prompt requests yes or no on all seven, with a one-line reason for each yes.